An engineer at a finance software company, Amara, is staring at an empty JSON file. She has to describe her team's add-on so that it is understood wherever people use Claude and in the public listing, and she doesn't want to guess at field names.

The file she is writing is a Claude plugin's manifest, `.claude-plugin/plugin.json`. Every Claude surface and Anthropic's directory read these fields: `name`, `displayName`, `version`, `description`, `author`, and `license`. The `author` value is an object with `name` and `url`.

```json
{
  "name": "expense-reports",
  "displayName": "Expense Reports",
  "version": "1.0.0",
  "description": "File, track, and approve expense reports from a conversation, using your finance system's connector and your company's approval rules.",
  "author": { "name": "Example Corp", "url": "https://example.com" },
  "license": "MIT"
}
```

Amara replaces the example values with her own. Setting `license` here also meets the directory's license requirement.